A thinking block's `signature` must return to the Claude API whole and unchanged. When it was cut short, changed, or sent empty, the request fails with a 400 `invalid_request_error`:

```text
messages.{i}.content.{j}: Invalid `signature` in `thinking` block
```

Keep the entire signature wherever you store conversation history. For streamed responses, let the SDK's helper build the message, because that keeps the `signature_delta` event.